**Q: I've integrated plenty of REST APIs, so I assume changing an organization webhook endpoint in the Claude API means a PUT with the full object. Correct?**

No on both counts. The Claude API's beta organization Webhooks API updates an organization webhook endpoint with POST, sent to the path that carries the endpoint's ID:

```
POST /v1/organizations/webhooks/{webhook_endpoint_id}
```

The update is partial: only the fields you send in the request are changed. You don't need to resend the whole object, because fields left out of the request are not altered. Keep the ID in the path, since `POST /v1/organizations/webhooks` without it is the operation that creates an organization webhook endpoint.